**Q: Claude Code changed my artifact's file, yet I never saw an `Edit` or `Write` call. What happened?**

You most likely saw a one-step artifact update. An artifact is the live page Claude Code publishes to claude.ai, and a one-step update is a small change that Claude makes to the artifact's file as part of publishing it, instead of through a separate `Edit` or `Write` call.

When a publish prompt contains a sentence such as `Also makes 1 edit to that file on disk.`, this is what's going on. Once you approve that prompt, Claude Code publishes the page first and then writes the change to your file. Setting `CLAUDE_CODE_ARTIFACT_PUBLISH_EDITS` to `0` and relaunching Claude Code turns the behavior off.